Felix, an office IT generalist, has his room-booking MCP server running over HTTP on his desktop. The terminal window is occupied by the running server, and he wants Claude Code to use this version without disturbing the older one he registered as `rooms`.

Claude Code runs on the same computer as the server, so it can connect to the localhost URL. Felix opens a second terminal and adds the server there:

```bash
claude mcp add --transport http rooms-http \
  http://localhost:8000/mcp
```

The `--transport http` option tells Claude Code that the server uses Streamable HTTP, the MCP transport in which an app connects to a server at a URL. The name `rooms-http` is his own choice, and it differs from the name of the stdio version. He can run `claude mcp list` next, and once it shows Connected, start Claude Code in that terminal and ask for a room.